`http2debug=1` and `http2debug=2` in `GODEBUG` must not be set wherever `cma-dispatcher`, the Claude Managed Agents dispatcher for Kubernetes, runs with real credentials. With either value, Go writes to standard error every header of each HTTP/2 request sent, values included, and up to 256 bytes of each body chunk received. The environment key, the Kubernetes token and work item secrets can then reach the log. `http2debug=2` also logs received headers and sent body chunks, which can expose pod tokens, assignment nonces and the start of each handed-out work item. `serve` and `preflight` log a WARN line at startup while it is on.